Priya maintains a small add-on for Claude Code that counts tool calls, and she wants a way to zero the counter. She has been asking Claude for edits, then quitting and restarting to see whether they work.

Her add-on is a mod: a Claude Code plugin whose entry file, the hooks module, holds JavaScript or TypeScript functions that run on events (Claude Code v2.1.287 or later). The restarts are unnecessary if she starts the session with `--plugin-dir` pointed at the mod's directory, because what Claude writes then loads in that same session:

```bash
claude --plugin-dir ./first-mod
```

She then asks, for example, `add a /tally-reset command to this mod that sets the tally back to zero`. Claude edits the hooks module, runs `claude plugin validate` and fixes whatever it reports. The mod reloads when Claude's turn ends, so she can type `/tally-reset` as soon as Claude finishes.